**If I change the bucket for one region in a profile's Google data controls, the other regions are left alone, right? I don't have to resend them?**

Right. The Update Google-Managed Data Controls endpoint in the Claude API's beta User Profiles API leaves the controls and regions you omit as they are:

```http
POST /v1/user_profiles/{user_profile_id}/providers/google/data_controls
```

It can turn a control on or off, or change the key or bucket set for a region. To see the profile's encryption keys and storage buckets for Claude on Google Cloud's Agent Platform, with each region's status, send a `GET` to the same path.